**Q: Total beginner here. I added an OpenTelemetry destination in the Claude Console and the Delivery column says "No data". Did I get the URL wrong?**

"No data" says nothing about the URL yet. It means the Claude API hasn't tried a delivery to that destination. Send a Messages API request in a workspace that the destination covers, then look again. The column, on the Console's OpenTelemetry settings page, can be up to a minute late.

It shows one of four states:

- **Healthy:** the last delivery succeeded.
- **Failing:** the last delivery failed. Hover over it to read the error.
- **No data:** no delivery has been attempted.
- **Disabled:** the destination receives no spans. Hover over it for the reason.

A wrong path in the URL would likely appear as Failing with a 404 error.